A graduate student running coding agents on a small lab budget wants to know when an idle machine shuts off, and whether a busy one could keep running all night.

The Modal self-hosted sandbox demo in Anthropic's claude-quickstarts repository has two limits. The first is the idle policy, which is the SDK default. The runner, `sandbox_runner.py`, exits 60 seconds after a `session.status_idle` event that carries `stop_reason: end_turn`. Any other event resets that clock, so a session that keeps producing events keeps its runner alive.

The second limit is a one-hour hard timeout on the Modal Sandbox itself. Work files are not tied to one Sandbox, because a per-session `modal.Volume` mounted at `/workspace` keeps the agent's working tree across sandbox restarts for the same session.